A medical writer at a small biotech has to draft the opening part of a trial protocol and wants to know how long it should run and how to divide it up. She is using the clinical-trial-protocol skill, a Claude Code skill in Anthropic's healthcare plugin (GitHub repository anthropics/healthcare).

The skill's Step 2, called Clinical Protocol Foundation, answers both questions. It tells Claude to write the protocol's Section 2, the Introduction, at a target of about 400 lines in three subsections:

- 2.1 Study Rationale, 50 lines
- 2.2 Background, 250 lines
- 2.3 Risk/Benefit Assessment, 100 lines

Background has the largest target of the three, so she can expect it to make up most of the Introduction. What Claude produces is a preliminary protocol only, and it does not constitute FDA or IRB determination or approval.